When continuing a Claude turn would need a request too large for the context window or the request size limit, the API gives the client no token to continue with. Compaction requests are always in the same position. For a short response the outcome is uncertain, as a token may or may not be present, and further conditions can also block one. Code that uses the Resumable Messages beta therefore cannot assume that each stop carries a resumption token.